**Surely only system prompt and user message edits matter? I delete old assistant filler and reorder a few turns before resending to Claude Haiku 5.5.**

Both of those count as changes. On models with preserved thinking, the prefix check compares `system`, `tools`, and earlier messages with what came before each thinking block when Claude produced it. Changing, inserting, moving, or deleting an earlier message fails it, whichever role the message has. Editing text that sits ahead of a thinking block inside that block's own message also counts.

Size offers no protection: a single word altered in a tool description is enough. Thinking that already follows the edit becomes invalid. To avoid this, send assistant turns back exactly as returned and put updates in a new message at the end.